**The built-in Admin role in Claude Tag**

The built-in **Admin** role of a Claude organization doesn't include the **Claude Tag Admin** permission, despite the similar names. In Claude Tag, the Claude app in Slack, a member with the **Admin** role can take the actions open to any channel member, and only in channels they belong to. Examples include writing channel memory and creating, listing, or disabling a scheduled job. Creating access bundles or binding them to scopes still needs an Owner or a Claude Tag admin.